# How to Use Plugin Marketplaces With GitLab or a Local Command in Claude Code

A plugin marketplace is a place from which Claude Code installs plugins. These steps rely on changes from Claude Code 2.1.229 and 2.1.232.

1. **Point at a GitLab repository.** Version 2.1.232 added GitLab support, so a bare `gitlab.com` repo URL clones the way a `github.com` URL does. URLs with nested subgroups work too.

2. **Pick a setting name.** The 2.1.232 release began accepting two friendlier aliases. `additionalMarketplaces` stands for `extraKnownMarketplaces`, and `allowedMarketplaces` stands for `strictKnownMarketplaces`.

3. **Install the plugin.** Run the install command in a session:

   ```
   /plugin install plugin@marketplace
   ```

   As of 2.1.232 this command refreshes the marketplace before installing. A newly published plugin therefore installs without a manual marketplace update.

4. **Use a `command` source when a local program knows the location.** Version 2.1.229 added marketplace `command` sources. A local command, an IDE for example, prints the plugin directory. Claude Code re-resolves that directory each session and applies it without a restart. With `mode: "link"`, the directory is used in place.

5. **Know how GitLab credentials are treated.** Release 2.1.232 added secret redaction for nine GitLab token families: `glrt-`, `gloas-`, `glptt-`, `glagent-`, `glimt-`, `glsoat-`, `glcbt-`, `glft-` and `glffct-`. Routable `glpat-` and `gldt-` tokens are redacted in full. The config store of `glab`, GitLab's command-line tool, received the same sandbox and credential-path protection that the GitHub tool `gh` has.